While testing her bike-share Model Context Protocol (MCP) server, Leila presents a token that was issued for a different internal service, and it gets in. She had assumed the SDK setting that mentions her server's URL would catch this.

With the MCP TypeScript and Python SDKs, the token is validated in the verifier, the code she supplies to check tokens. Setting `expectedResource` (TypeScript) or `validate_token_resource` (Python) makes the SDK compare the `resource` value her verifier returns with the server's URL. The SDK doesn't check the token's audience, so a verifier that always returns the server's URL passes that comparison every time.

Leila's verifier must check `aud` in the token introspection response before it returns `resource`. The field has to be present and contain the expected audience, usually her server's URL. Otherwise the verifier rejects the token.